# Test plan: error fixtures for a Claude Compliance API client (Python)

These fixtures pair a status code with an error object, so that a client's error handling can be exercised offline.

```python
FIXTURES = {
    "retired_scope": (403, {
        "type": "permission_error",
        "message": "Missing required scopes. Got: ['read:compliance_org_settings'] Needed one of: ['read:compliance_org_data', 'read:org_audit']",
    }),
    "no_delete_scope": (403, {
        "type": "permission_error",
        "message": "Missing required scopes. Got: ['read:compliance_user_data'] Needed: ['delete:compliance_user_data']",
    }),
    "org_settings_refusal": (403, {
        "type": "permission_error",
        "message": "any wording",
        "details": {"error_code": "organization_requires_own_api_key"},
    }),
    "bare_404": (404, {"type": "not_found_error", "message": "Not found"}),
}
```

**`retired_scope`.** A key with only `read:compliance_org_settings` receives this on every call to `GET /v1/compliance/organizations/{organization_id}/settings`. Expect no retry, since the scope is retired, grants nothing and cannot be selected for new keys.

**`no_delete_scope`.** A read-capable Compliance Access Key attempted a `DELETE` on a chat, file, project or code artifact. Expect the client to ask for a new key with `delete:compliance_user_data`. The split between the two scopes stops read-only audit keys from deleting.

**`org_settings_refusal`.** An organization's compliance settings blocked a delete in the new projects experience. The placeholder message is deliberate: `DELETE /v1/compliance/apps/projects/{project_id}` and `DELETE /v1/compliance/apps/chats/files/{claude_file_id}` word the refusal differently, so the client must read `error.details.error_code` and must not report a scope problem.

**`bare_404`.** Run this against a list call as well as a single-resource call. Expect the client to flag an unauthenticated request or a nonexistent path and to mark nothing as deleted. Add a separate case for the Security posture endpoint, where a bare `Not found` has other causes and does not indicate failed authentication.